**I'm our AWS admin and can create KMS keys all day. Is that enough to start setting up CMEK on Claude Platform on AWS?**

No, AWS rights are only part of it. Customer-managed encryption keys (CMEK) on Claude Platform on AWS have prerequisites on both the AWS side and the Claude side, including these three:

- CMEK is turned on for your organization.
- You hold the **Admin** role in the Claude Console.
- You can create AWS KMS keys and set key policies, meaning `kms:CreateKey` and `kms:PutKeyPolicy`.

Those KMS permissions have to apply in the AWS account that hosts your organization, so rights in a different account don't meet the requirement. Confirm your Claude Console role before you begin.